**To get three separate opinions on a code change, do I need to create Reviewer A, Reviewer B and Reviewer C in Claude Managed Agents?**

One reviewer definition is enough. In Claude Managed Agents (beta), a specialist on the lead's roster (its list of agents available for delegation) can be spawned several times on the same input, and each spawn runs in its own thread with a fresh context. An engineering lead can send identical changed paths and invariants to three concurrency-reviewer threads while a test-writer task runs in parallel. It then merges the findings and removes duplicates.

Ask for this in the lead's `system` prompt. Keep the pattern away from agents that answer one question at a time, such as document Q&A or support agents, unless the user explicitly asks for a checker: every extra pass multiplies the cost of each answer.